# Questions about the run order of a Rust MCP client

These answers trace `mcp-client-rust`, the example Model Context Protocol (MCP) client built on the `rmcp` 3.4 Rust SDK, from startup to a Messages API reply.

**What exists right after `MCPClient::new`?**
Only an HTTP client, made with `reqwest::Client::builder().timeout(REQUEST_TIMEOUT).build()`. The session is `None`, and the tool list and the map of output schemas are both empty.

**How does the server get started?**
`connect_to_server` takes the command-line arguments as `server_args`, builds a tokio `Command` from `server_args[0]`, hands the remainder to `command.args`, and passes the command to `TokioChildProcess::new(command)`. Calling the method while a session is open fails with "Client is already connected to a server".

**Which protocol revision does it speak?**
The revision is negotiated. With `config` as the client's `ClientConfig` and `process` as the child process, the call is:

```rust
let session = config
    .serve_with_lifecycle(
        process,
        ClientLifecycleMode::Auto {
            preferred_versions: vec![ProtocolVersion::V_2026_07_28],
            legacy_version: Some(ProtocolVersion::V_2025_11_25),
        },
    )
    .await?;
```

`Auto` tries `server/discover` and otherwise uses the 2025-11-25 `initialize` handshake, as the Python and TypeScript example clients do.

**What is sent to the Messages API?**
A serialized `MessagesRequest`, whose fields are `model`, `max_tokens`, `messages` and `tools`. The client's constants set the model to `claude-haiku-5-5` and the token cap to 10000.

**What is kept from the reply?**
`MessagesResponse` deserializes a lone field, `content: Vec<Value>`, where each `Value` is a raw JSON content block.

**How does the code tell raw blocks apart?**
The helper `block_type` evaluates `block.get("type").and_then(Value::as_str).unwrap_or_default()`. It returns the block's `type` as a `&str`, or an empty string if the block has none.